**Q: The server chart for self-hosted Claude Managed Agents is installed on GKE. How do I install the sandboxes, and is `release` only a server setting?**

Both charts need `release`. Copy the line from `cma-server-values.yaml` into the sandboxes values file, `cma-values.yaml`, because the sandboxes chart also refuses `helm upgrade` without it. A GKE file sets the platform, your registry, the release version, and an `egress` block that controls sandbox network access. Substitute your own values in this example, which allows the public internet and suits only agents that handle neither sensitive data nor untrusted content:

```yaml
platform: gke
release: 1.2.3
image:
  registry: us-docker.pkg.dev/my-project/cma
egress:
  mode: publicInternet
  clusterCIDRs:
    - 203.0.113.10/32
  cmaServer:
    pods:
      namespace: cma-server
      matchLabels:
        anthropic.com/role: server
    port: 8400
```

Install from the extracted release archive's top directory:

```bash
helm install cma kubernetes/chart --namespace cma -f cma-values.yaml --wait
```